The model IDs for a capability-first approach, in which a project starts with a highly capable Claude model and optimizes for efficiency later, are these:

| Model | Model ID |
| --- | --- |
| Claude Opus 5.6 | `claude-opus-5-6` |
| Claude Fable 5.2 | `claude-fable-5-2` |
| Claude Mythos 5.2 | `claude-mythos-5-2` |

Claude Mythos 5.2 is available only to organizations verified through Anthropic's verification programs. In each of the three models, adaptive thinking is always on.